**Creating, reading, updating and listing Claude Tag bundles**

Four operations on a Claude Tag bundle are available in the Anthropic Python SDK, and deleting a bundle is not among those in the SDK reference. On /v1/organizations/claude_tag/bundles, POST creates a bundle and GET lists them as `SyncPageCursor[BetaClaudeTagBundle]`. On /v1/organizations/claude_tag/bundles/{bundle_id}, GET reads a bundle and POST updates it. Creating, reading and updating each produce a `BetaClaudeTagBundle`. The beta methods are `create`, `list`, `retrieve` and `update` on `bundles`.

```python
bundles = client.beta.organization.claude_tag.bundles
new_bundle = bundles.create(**params)
page = bundles.list(**params)
bundle = bundles.retrieve(bundle_id)
updated = bundles.update(bundle_id, **params)
```